# Exact strings: four Claude Platform identifiers and when to type them

Automation depends on exact identifiers, so this card collects literal values introduced in late 2026.

**`experimental-claude-tag-2026-10-21`** is a beta header. The Claude Tag API endpoints added on December 3, 2026 used it. They read and replace two lists in an Access bundle: its GitHub repositories and its plugins. They were in beta for Claude Enterprise organizations. The date inside the header is earlier than the date the endpoints arrived, so copy it as written.

**`anthropics/anthropic`** is the Terraform Registry source address of the Claude Platform Terraform provider, launched in beta on December 3, 2026. The first part is plural and the second is singular. The provider manages organization resources (workspaces and service accounts, for example) and Claude Managed Agents resources (agents and vaults, for example) as code.

**`order_by=updated_at`** belongs to the Compliance API's remote session list. From December 3, 2026, pairing it with `updated_at.gte` or `updated_at.gt` returned only the sessions with activity since the given time, which suits a polling client:

```
order_by=updated_at&updated_at.gt=<time>
```

**`external_storage.failed`** and **`external_storage.recovered`** are event types added on November 23, 2026 to organization webhooks, which were in beta. Anthropic checks each bucket used as customer-owned storage once a day. The first event is sent when a bucket fails that check, and the second when the bucket passes again. A Python handler can branch on the names:

```python
def bucket_is_healthy(event_type):
    if event_type == "external_storage.failed":
        return False
    if event_type == "external_storage.recovered":
        return True
    return None
```